Marek maintains the nightly build jobs at a robotics company. His colleagues reach Claude Code through the company's central proxy by signing in, and he assumed that his unattended pipeline should connect the same way. At 2 a.m., though, nobody is there to click anything.

The proxy is Claude apps gateway, Anthropic's self-hosted gateway between Claude Code and the model provider. Signing in to it is a browser-based single sign-on (SSO) step, and a developer has to approve it. For that reason, CI pipelines should not point at the gateway. Marek should point them directly at the upstream, meaning the provider that the gateway forwards to. His company's upstream is Amazon Bedrock, so the nightly jobs go straight to Bedrock while developers keep signing in with `/login`.